**Keeping one instruction file for every coding tool, including Claude Code**

A team may want all of its coding tools to follow one `AGENTS.md`, yet Claude Code doesn't always read that file by itself. Claude can skip it when the project has a `CLAUDE.md` too, when you chose the `claude-md` value for **Project instructions** (which reads `CLAUDE.md` files only), or in sessions where `AGENTS.md` support is unavailable. In each situation, place a `CLAUDE.md` next to `AGENTS.md` and import the shared file from it:

```markdown
@AGENTS.md
```

That line is the `@AGENTS.md` import, and it gives Claude the shared instructions through `CLAUDE.md`.